A banner saying that a task runs only on this computer marked a Claude Cowork task begun locally before October 6, 2026 on a Pro, Max, or Ultra plan. When new tasks switched to the cloud that day, such tasks were left in place so that they could be finished. The same did not apply to scheduled tasks that had been created on the computer, which were transferred to the cloud automatically.